On Monday, a service desk at a transit authority receives a dozen identical tickets. Developers who were signed in last week now see `TLS certificate changed since you connected` and are told to log in again.

Claude Code, in early access on Claude for Government, asks each user to trust the gateway certificate's SHA-256 fingerprint when first connecting from a device. This message, with its request to run `/login`, means that the gateway certificate was renewed or that the agency's TLS inspection presents a different one.

The administrator confirms the new fingerprint with the agency's Anthropic representative, or with the team that runs the inspection, and sends it to users. Each user runs `/login` at the Claude Code prompt, accepts the fingerprint, and signs in again. Claude Code shows the fingerprint's first 16 characters, which users compare ignoring colons and letter case.